**`not_available` settings and Claude Tag Bundle plugins**

The `not_available` setting blocks adding a plugin to a Bundle when an administrator set it on the plugin. It also blocks when the plugin has no organization-wide setting and an administrator made it the marketplace's default. If the plugin's setting shows `not_available` merely because nobody chose a value, you can still add it. Separately, a group of members having its own installation setting for the plugin prevents the addition. Blocked requests return `400` with `plugin_not_available` in the beta Claude Tag API, available only to Claude Enterprise organizations.